**Storage region shows `failed` in our Google-managed project data controls. Will it retry by itself, or do I need a brand-new bucket?**

Neither. A `failed` status means the region stopped retrying verification before the configured Cloud Storage bucket passed, so waiting won't move it forward. To restart verification, send the region a bucket again. It can be the same bucket, so you don't have to create a new one.

Before resending, read the region's `failed_checks` array in the response of the Claude API's beta Get Google-Managed Project Data Controls endpoint, which covers Claude on Google Cloud's Agent Platform. It lists the checks that the last reported verification attempt failed. If the failed bucket was a replacement, `effective_bucket` still shows the previous one.